A field engineer named Tomás opens his laptop at a substation where the network lets through his company's gateway but blocks most outside addresses. His coding assistant worked at the office yesterday. Here it won't launch, even though the gateway that serves its model requests is reachable.

Tomás is signed in to his organization from Claude Code, and that organization manages Claude Code through the Enterprise Admin Console. Model requests go to the organization's connection, meaning the provider or gateway on the console's **Connection** page. The settings come from Anthropic, though, and Claude Code downloads them at every start. While a developer is signed in, Claude Code doesn't start if it can't reach Anthropic to download those settings.

A reachable gateway is therefore not enough. To start Claude Code while signed in, Tomás needs a network from which it can reach Anthropic as well.